The preserved-thinking migration probe replays captured Claude Messages API requests under the `thinking-binding-controls-2026-08-01` beta header to test whether `thinking` blocks still match their history, and it prints every change it makes. It caps `max_tokens`, turns `stream` off unless asked, sets `tool_choice` to `none`, sets `temperature` to 1 and removes `top_p` and `top_k`. The thinking type becomes `adaptive`, whether it was missing, `enabled`, `between_tools` or `disabled`. None of this alters the check's verdict.